# Domain entries in Claude Tag: the basic model

A Claude Tag Bundle can hold domain entries. Each entry names one or more hosts and either allows or blocks Claude's network requests to them, so the entries in a Bundle control which services Claude can reach. The Claude Tag API manages these entries. That API is in beta, uses the beta header `experimental-claude-tag-2026-10-21`, and is open only to Claude Enterprise organizations.

Enforcement happens in Agent Proxy, which is Claude Tag's network layer. Suppose Claude runs `curl` against `status.example.com` while working in a support channel. The request passes through Agent Proxy on its way out. When an allow entry matches it, the request goes through. When a block entry matches it, Agent Proxy refuses it.

A request can also match nothing: no domain entry and no credential. Agent Proxy then falls back on the network access setting of the channel's environment, meaning the sandbox that Claude works in. One exception narrows this fallback. If some entry names `status.example.com` and allows only certain methods or paths, unmatched requests to that host are refused instead of being handed to the environment's setting. Allowing only certain methods is the default for an allow entry, so the exception applies to any allow entry created with default settings.

Three jobs call for domain entries. The first is letting Claude call a service that needs no credential, such as a status API. The second is stopping Claude's requests to a host. The third is auditing which hosts a Bundle allows or blocks. A service that requires a key or password is handled with a credential instead, and a request that a credential matches needs no domain entry.